When you scan with the Claude Security plugin through a third-party provider and your account lacks access to the version that the `sonnet` alias selects there, the remedy is to pin model versions in Claude Code. Include `ANTHROPIC_DEFAULT_SONNET_MODEL` among the pins. The issue arises because some supporting steps in the scan rely on `sonnet`, and a third-party provider may map that alias to a version other than the one the Anthropic API uses.